Finding your version in the list after a `5xx` proves storage and nothing more. On Claude Platform's Plugins API, the plugin's skills may still be unusable for members, because the server may not have finished registering them with claude.ai. Once the version's scan and the installation settings are ruled out, the fix depends on whether the plugin is pinned. Both cases are covered by the steps for the `registration_pending` error.